**Told the organization already has 20 domain names**

Publishing or editing a Linked billing app can halt at a notice that the organization already has 20 domain names. No DNS record accompanies it, and moving forward isn't possible until the cause is resolved. Other notices can appear in the same spot with the same blocking effect. Contact Anthropic support for assistance. The notice is displayed in the Claude Console's **Prove your domain** dialog box, part of the Claude Platform OAuth beta.